**No separate location option when defining a Bedrock agent**

Picking where the model runs doesn't involve a dedicated setting in the Amazon Bedrock beta of Claude Managed Agents, since inference geo isn't offered. The location is encoded at the front of the model ID instead, in a prefix like `eu.`, `global.` or `us.`. That ID is one of two things that every new agent needs, the other being an IAM role. An ID of this form, such as `us.anthropic.claude-sonnet-5-5` for a US region, is called an inference profile ID.